**How a passing telemetry destination test is reported**

When a telemetry destination replies to the Claude API's test span with a 2xx status, the test counts as passed. The response of the beta Test a Telemetry Destination endpoint records this in its `result` field, whose `type` is then `success`. A caller who finds that value knows the destination gave a 2xx answer. The object type for this result is `BetaTelemetryDestinationTestSuccess`.